The Vercel connector in the Claude marketplace, which is Vercel's official MCP server and is called Vercel MCP, provides seven tools. Its listing names them as follows:

```
search_vercel_documentation
list_projects
get_project
list_deployments
get_deployment
get_deployment_events
list_teams
```

Three of the names begin with `list_`, three begin with `get_`, and one begins with `search_`. Going by the names, the tools concern documentation, projects, deployments, deployment events and teams.